**How many tools does the monday.com connector in the Claude marketplace have, and which ones create or change work?**

The monday.com connector's listing in the Claude marketplace shows 24 tools. Those for creating and changing work include these eight:

- `create_items_and_tasks`
- `create_boards_and_projects`
- `create_workflows_and_approvals`
- `create_dashboards_and_portfolios`
- `create_forms_and_intake`
- `create_notifications_and_updates`
- `create_update`
- `update_items_owners_and_status`

Seven of the eight names begin with `create_`, and `update_items_owners_and_status` is the one named for changing existing items, owners and status. Note that `create_update` and `create_notifications_and_updates` appear as two separate tools.